A consultant must brief a client on how the regulator categorizes their endoscopy accessory. She wants a checklist of what a proper lookup should bring back.

Step 2A.1, Device Classification, in the Clinical Trial Protocol skill supplies one. The skill is a Claude Code skill in Anthropic's anthropics/healthcare repository. It tells Claude to query the FDA Product Classification Database for the device type taken from the intervention metadata and to extract five items: the device class (I, II or III), the product code, the CFR regulation in the form 21 CFR XXX.XXXX, the special controls if the device is Class II, and the official classification device name.

The skill's sample status output shows how a result can look:

```
✓ Found: Product Code "GEX", Class II, 21 CFR 876.1500
```

The class then drives the pathway decision in Step 2A.2.